**Handling `agent.custom_tool_use` on arrival**

`agent.custom_tool_use` is the Claude Managed Agents event for a call to a custom tool, which is a tool that the client's own code runs. In a session with async tools, its `evaluated_permission` field decides the next step. With `allow`, the client starts the tool immediately and does not wait for an idle. With `deny`, the client never runs the call.

```python
if event.type == "agent.custom_tool_use" and event.evaluated_permission == "allow":
    threading.Thread(target=run, args=(event,)).start()
```

In this Python fragment, `run` is the client's function that executes the tool and sends its result.